Tomás writes a demo in which Claude walks through a single museum website. He wants to adjust the actions for moving between pages and handling tabs, but he has been guessing at their spellings.

The browser toolset in the Claude Messages API, a `tools` entry with `type: "browser_toolset_20260801"`, names these members exactly: `navigate`, `new_tab`, `close_tab`, `list_tabs` and `switch_tab`. A member is one part of the browser tool family, and each of the five can be given overrides under its own key in the entry's `configs` object. To withhold `new_tab` from the model, he writes:

```json
{"type": "browser_toolset_20260801", "configs": {"new_tab": {"enabled": false}}}
```

The other four have no key in this example, so their defaults apply. Those defaults are set per member.